**After an upload to Claude's Files API I have an `uploaded` object in TypeScript. Should I pass that whole object when I look up, download or delete the file?**

Pass only the ID. `client.files.retrieveMetadata`, `client.files.delete` and `client.files.download` each take the file ID as a plain string, such as `"file_011CNha8iCJcU1wXNR6q4V8w"`. On the object that `client.files.upload()` returns, that string is `uploaded.id`.

```typescript
import Anthropic from "@anthropic-ai/sdk";

const client = new Anthropic();
const fileId = "file_011CNha8iCJcU1wXNR6q4V8w";

const meta = await client.files.retrieveMetadata(fileId);
const response = await client.files.download(fileId);
await client.files.delete(fileId);
```

All three methods need `@anthropic-ai/sdk` 0.119.0 or later and use no beta header. Neither Amazon Bedrock nor Google Vertex AI offers the Files API.